Several common Dart tasks each have a matching Claude skill. Writing unit tests maps to `dart-add-unit-test`, building command-line applications to `dart-build-cli-app`, and collecting coverage to `dart-collect-coverage`. Fixing runtime errors is handled by `dart-fix-runtime-errors`, generating mock objects by `dart-generate-test-mocks`, and moving from `package:matcher` to `package:checks` by `dart-migrate-to-checks-package`. All six are among the skills included in the Dart and Flutter plugin for Claude.